An event-listing aggregator keeps several browser tabs open while Claude compares venues. Its handler raises an error whenever a call doesn't say which tab to use, and calls like this one keep failing:

```json
{
  "type": "tool_use",
  "id": "toolu_01D7FLrfh4GYq7yT1ULFeyMV",
  "name": "left_click",
  "toolset_name": "browser",
  "input": { "target": { "type": "ref", "ref": "ref_3" } }
}
```

The call is valid. In the browser use tool (`browser_toolset_20260801` on the Claude API), each member tool's `input` is exactly the parameters listed for that member. For `left_click` those are `target`, an optional `modifiers`, and an optional `tab_id`. Wherever `tab_id` is optional, leaving it out means the active tab. The handler should click the element referenced as `ref_3` in whichever tab is active, and use a different tab only when `tab_id` names one.